The machines in Kenji's robotics lab are a mixed set. Some Linux boxes have x64 processors and others arm64, and a few use the musl C library where the rest use glibc. The lab network can't reach `downloads.claude.ai`, and Kenji is building a spreadsheet to work out which boxes Claude could connect to.

Every Linux combination on his sheet is covered. The offline installer for Claude Desktop on third-party (3P) includes the remote server and the Claude Code engine for Linux hosts on x64 and arm64, with glibc or musl. These are the two programs that Claude Desktop puts on a host for an SSH remote session. The app uploads them over the SSH connection and uses its bundled copies without a setting.

If Kenji adds macOS or Windows machines to the sheet, they fall outside this coverage, since the offline installer includes neither program for them.